Every night a script on Devon's build server runs Claude Code to summarize the day's commits. It worked for weeks, then one morning the pipeline was red and nothing in the script had changed.

Devon had set the job up under his own sign-in to his organization, whose Claude Code settings come from the Enterprise Admin Console. That sign-in ends at some point, and a scheduled job or CI job running under it can't start Claude Code afterward. The job receives the same message a developer would see, and it exits with code 1.

With Claude Code 2.1.347 and later, the job's output shows the sign-in's end date in advance. On such a version, Devon can read the date in the job log and run `claude auth login` again in the job's account before then.